**Q: I've used other Anthropic betas. Am I right that the IP Allowlist API needs a beta header, and that the first call is just fetching the list we already have?**

Correct on both points. Anthropic's Dec 9, 2026 announcement of the IP Allowlist API says to start by reading the organization's current IP allowlist (its list of permitted IP addresses) through the Admin API with this request:

```
GET /v1/organizations/ip_allowlist
```

The request goes out with this beta header:

```
admin-ip-allowlist-2026-10-22
```

Anthropic points to the IP Allowlist API docs, which show how the call is made. The same API also lets an organization replace its list. It is in beta for eligible Claude Enterprise and Claude Console organizations, and it may change during the beta.